**URIs, subdirectories and pages in `resources/directory/read`**

`resources/directory/read`, the optional directory method of the Model Context Protocol (MCP) Skills extension, takes directory URIs with no trailing slash, as in `skill://code-review/references`. Results contain direct children only, and a child directory is marked `mimeType: "inode/directory"`. To descend, the client issues another request for that child directory. Results support pagination through `cursor` and `nextCursor`. The method may be called only when the server declares `directoryRead: true`.